Two injected tags make up context awareness, a capability that only Claude Sonnet 4.5 and Claude Haiku 4.5 have. The Claude API adds both itself; you enable nothing and never send them. The first appears in the system prompt of every request and states the total context window:

```xml
<budget:token_budget>200000</budget:token_budget>
```

The second follows each tool call and states the remaining capacity:

```xml
<system_warning>Token usage: 35000/200000; 165000 remaining</system_warning>
```

Claude Sonnet 4.5 is retired on Anthropic-operated platforms, while partner-operated platforms set their own retirement schedules.